**`ComplianceSettingsState` (Claude API, Compliance Settings)**

`ComplianceSettingsState` is a type in the Claude API's Compliance Settings that takes one of two object forms.

```
ComplianceSettingsState = ComplianceSettingsStateEnabled or ComplianceSettingsStateDisabled
```

`ComplianceSettingsStateEnabled` is an object with the field `type: "enabled"`, and the default of that field is `enabled`. `ComplianceSettingsStateDisabled` is an object with the field `type: "disabled"`, whose default is `disabled`. The `type` value is what distinguishes one form from the other.